The agent helper is the signed binary that Claude Desktop on third-party (3P) launches to run chats, tasks, and Code sessions. With the standard Windows installer, it is at this path:

```
%LOCALAPPDATA%\Claude-3p\claude-code\<version>\<build-id>\claude.exe
```

The helper is Authenticode-signed, and its publisher is `Anthropic, PBC`. The Windows offline installer is different: it keeps the helper inside the installed app package.